**Skills and MCP features in the Claude API: three "No" ratings**

Agent Skills, reached at `/v1/skills` or with `skills` in `/v1/messages`, have their data retained according to Anthropic's standard policy. The MCP connector, enabled with `mcp_servers` in `/v1/messages`, follows standard policy too. MCP tunnels, at `/v1/tunnels`, are a research preview. None of the three is eligible for HIPAA readiness or for zero data retention, which here means both Legacy ZDR and Enterprise Frontier Safeguards ZDR (beta).